`study-plan.yaml` is an optional input to the bar-prep-questions skill in the law-student plugin of Anthropic's claude-for-legal repository. Its full path is:

```
~/.claude/plugins/config/claude-for-legal/law-student/study-plan.yaml
```

The file is written by a different skill, `study-plan`, and bar-prep-questions loads it only if it exists. When the plan has a session scheduled for today, or specifies weak subjects to weight, bar-prep-questions is told to honor it.